After shutting down its old mobile web version, a ferry-timetable service has a leftover return address in its Claude account login settings. The developer also wants the main address at the top of the list. He has left both alone for months, worried that touching them would interrupt commuters signing in.

Sign in with Claude (beta) treats both edits as safe from review. On a live OAuth app, removing redirect URIs, the addresses the browser comes back to after sign-in, or reordering them doesn't start a review, and nothing has to be on a proven domain.

Check the app's status in the Claude Console first. If a review is underway, every redirect URI change, removals and reordering included, requires the homepage to be on a proven domain, meaning one verified with a DNS TXT record.